To keep costs predictable, a solo developer selling a market-research newsletter put a budget on each Claude Managed Agents (beta) session; the amount is in cents, so "500" is $5. This week the session paused at its budget with a `budget_reached` idle. A dynamic workflow run that was gathering competitor prices then reported `workflow_run.status_ended`, yet the agent wrote nothing further.

Normally the agent takes a turn on a run's ending notice, the message that the server sends it after a run ends. A run that ends while the session is paused at its budget gets that turn only after the client raises or removes the budget. Waiting longer changes nothing.

The developer's code has to react to `budget_reached` itself: raise or remove the budget, then wait for a `session.status_idle` with `end_turn` and no run open.